A desktop support technician had several reports of the Claude pane in Office loading past chats slowly or not at all. Before escalating, she checked whether Anthropic learns which browser is involved.

Claude for M365 keeps chat history in the browser storage of the webview that Office provides, and it sends Anthropic metrics about that storage. The browser's family is attached to metrics for a database that is created, opens slowly, opens without its tables, or refuses to open. It is also attached for a page that stops using a database until the page reloads, and for a failed operation on saved chat history.

Two cases add the browser's major version: a database that refuses to open, and a page that stops using one. A slow open therefore carries the family alone, while a refused open carries both.